A winner of the Claude Opus 4.6 Hackathon, who was also the creator of an app called Respiro, was the subject of a founder profile that Anthropic published on claude.com on May 1, 2026. That founder is Kostiantyn Vlasenko, and his country is Ukraine. The profile belongs to a series about the people who build startups, which Anthropic titles "Day zero: founder stories."